Shipping a fix to a live MCP server, releasing an update to a live plugin, or taking an entry out of the Claude directory are all still open to a developer once a listing is published. Anthropic groups these under its "After publishing" guide: updating the server or plugin, and delisting. For plugins, a newer version that doesn't pass leaves the already published version unaffected.